**Q: I run my Claude Code verification skill by hand after literally every change now. I suspect that means I've set it up the wrong way. Have I?**

You've outgrown standalone. According to Delba de Oliveira's July 22, 2026 article on verification loops, running a standalone skill after every change signals that it should be embedded in the producing skill or chained after another skill. A standalone skill is invoked deliberately, after the artifact exists, and suits cross-cutting checks that don't apply every time: a pre-commit security scan, a pre-PR accessibility audit, or license-header verification across a repo. Its cost is that each invocation is a turn you have to remember to take.